**Q: My script reads `actor.email_address` from every row of the Claude Code Usage Report, and it crashes on some of them. Shouldn't each row have an email?**

Not every row does. In records from the Claude API's beta endpoint `GET /v1/organizations/usage_report/claude_code`, the `actor` field identifies who performed the Claude Code actions, and that can be either a user or an API key. The two have different shapes:

- A user has `type: "user_actor"` and an `email_address`.
- An API key has `type: "api_actor"` and an `api_key_name`, the name of the key that was used.

A user actor looks like this:

```json
"actor": {
  "email_address": "user@example.com",
  "type": "user_actor"
}
```

Check `actor.type` first, then read `email_address` for `"user_actor"` rows and `api_key_name` for `"api_actor"` rows.